A channel's notes, in Claude Tag, are where a correction goes when Claude saves it in a public channel. Claude draws on those notes for everyone in that channel, so one saved correction improves its later replies to all of them. A correction saved in a DM works differently: it stays with you.